`.Valid()` returns false in three situations for a response property in the Anthropic Go SDK: the property is absent, it is `null`, or it failed to unmarshal. A false result alone therefore doesn't reveal whether the Claude API sent a null or left the property out. `.Raw()` on the same `respjson.Field` does, when compared with `respjson.Null` (`"null"`) or `respjson.Omitted` (`""`).

```go
// res is a sample struct decoded from {"owners": 1, "name": null}
res.JSON.Name.Valid()                  // false
res.JSON.Age.Valid()                   // false
res.JSON.Name.Raw() == respjson.Null   // true
res.JSON.Age.Raw() == respjson.Omitted // true
```